When a season ends, a youth soccer league's scheduling app hides the old fixture sheets by adding their IDs to an "ignore" list in its own database. The sheets are still stored on Claude Platform, and the developer would rather remove them properly than keep growing that list.

The Claude Files API has an operation for this. DeleteFile removes a file through a `DELETE` request to `/v1/files/{file_id}`, where `file_id` identifies the file to remove:

```
DELETE /v1/files/{file_id}
anthropic-version: 2026-10-21
x-api-key: <key>
```

The end-of-season job can walk through the ignore list and send one such request per ID. The path is the same one that returns a file's metadata under `GET` (GetFile), so the HTTP method decides whether the file is inspected or deleted. No `anthropic-beta` header is needed, because the Files API is out of beta.